**Prefix checks: status and model list by family**

Prefix checks on thinking blocks, which test whether `system`, `tools`, or earlier messages changed after Claude produced a block, carry stable status on Claude Platform. The supported model IDs are:

- Fable: `claude-fable-5-2`, `claude-fable-5-1`
- Mythos: `claude-mythos-5-2`, `claude-mythos-5-1`
- Opus: `claude-opus-5-6`, `claude-opus-5-5`
- Sonnet: `claude-sonnet-5-6`, `claude-sonnet-5-5`
- Haiku: `claude-haiku-5-5`